**Reusing a schema that has length and range limits**

Existing JSON schemas often cap a string with `maxLength` or bound a number with `minimum` and `maximum`, and Claude structured outputs doesn't support those constraints. With most Claude SDK helpers, such a schema can still be passed in. The limits are stripped out and written into the field descriptions, every object gains `additionalProperties: false`, and only supported string formats remain. `minLength` is treated the same way as the other limits. This rewriting is called SDK schema transformation, and the Java SDK is one SDK that doesn't do it.